**Q: Someone no longer has admin rights on our parent organization. How do I find out from the Claude Compliance API what role they had before it was taken away?**

Find the `parent_organization_member_removed` activity in the feed at `GET /v1/compliance/activities`. It is recorded when a parent-organization admin role is removed from a user. The `role` field answers your question, because it holds the role the user had on the parent organization at the time of removal. Match the person with `user_id`, which identifies the user who lost the role. The `parent_organization_id` field names the parent organization whose admin roster changed. All three are strings. Filter the feed this way:

```
GET /v1/compliance/activities?activity_types[]=parent_organization_member_removed
```